**Taking inventory of plugins and deleting leftovers**

After a company hackathon, Dmitri suspects that his organization is cluttered with experimental add-ons nobody uses anymore. As the platform team's lead, he wants to see what exists and then clear out the ones the teams have abandoned.

Two beta methods in the Anthropic TypeScript SDK fit this cleanup of organization plugins. `client.beta.organization.plugins.list({ ...params })` issues GET /v1/organizations/plugins and gives back a `BetaPluginsPageCursor`. Once Dmitri has chosen a plugin to drop, `client.beta.organization.plugins.delete(pluginID, { ...params })` issues DELETE /v1/organizations/plugins/{plugin_id}, and its result is a `BetaDeletedPlugin` rather than a `BetaPlugin`.

```ts
const plugins = await client.beta.organization.plugins.list({ ...params });
const deleted = await client.beta.organization.plugins.delete(pluginID, { ...params });
```

In the snippet, `client` is the SDK client, `pluginID` identifies one plugin, and `params` represents each request's parameters.